A meeting-minutes tool rejects long transcripts as "too big for the model", although Claude Opus 4.8 should have room for far more. The developer traced the check to a value looked up at startup and found it was 128000.

The code read the wrong field. In the Claude Models API, `max_tokens` on a model object is the maximum number of output tokens, the ceiling on what the model writes. The context window is a separate value named `max_input_tokens`. For `claude-opus-4-8` the record shows 128000 for the first and 1000000 for the second.

```python
m = client.models.retrieve("claude-opus-4-8")
context_window = m.max_input_tokens   # compare transcript size with this
output_limit = m.max_tokens           # cap on the minutes written
```

With this Python SDK fix, transcript length is measured against `context_window`.